# `TaskCreatedHookInput` and `TaskCompletedHookInput` in the TypeScript Agent SDK

`TaskCreatedHookInput` and `TaskCompletedHookInput` are the inputs of the `TaskCreated` and `TaskCompleted` hook events in the TypeScript Agent SDK. They differ only in the `hook_event_name` literal. Each requires `task_id` and `task_subject`, and each may include `task_description`, `teammate_name` and `team_name`, all strings. `team_name` carries the session-derived team name, is deprecated since v2.1.178, and will be removed.

```typescript
type TaskCreatedHookInput = BaseHookInput & {
  hook_event_name: "TaskCreated"; // "TaskCompleted" in TaskCompletedHookInput
  task_id: string;
  task_subject: string;
  task_description?: string;
  teammate_name?: string;
  /** @deprecated since v2.1.178. Carries the session-derived team name; will be removed. */
  team_name?: string;
};
```